An agent that assigns crew to festival shifts gets pricier as each planning session lengthens. On every Claude API request, `cache_creation_input_tokens`, the count of tokens written to the prompt cache, is nearly the size of the whole conversation.

That signature is unhealthy, since writes should cover only about the last turn's additions. Three explanations are possible:

1. The prefix is being rewritten upstream of the breakpoint, the `cache_control` marker up to which the prompt is cached.
2. Thinking is enabled on a model that strips prior-turn thinking blocks, which invalidates the cache server-side.
3. A single turn appends more than 20 positions, pushing the previous entry out of the 20-block lookback window. Parallel tool-call runs collapse to one position.

Payload diffing and cache diagnostics cannot localize the second and third causes, so the developer rules those out first from the model and the turn shape.